An architect's office has hundreds of past project write-ups, and its developer, Sam, has one agent read them all before drafting a bid. The reading crowds the same context that the agent needs for writing.

A coordinator session in Claude Managed Agents (beta, `managed-agents-2026-04-01`) separates the two jobs. The coordinator is an agent that runs the subagents listed in its `multiagent` roster. Each subagent runs in its own context with only its own tools and reports its result back to the coordinator via `send_to_parent`. The volume of files a library-reading subagent opens therefore stays in that subagent's context.

Sam can state the shape of the report in the subagent's system prompt, as the Claude Cookbook's sales-proposal example (May 3, 2026) does for its case-study picker:

```
Return via send_to_parent: {"picks": [{"file": ..., "customer": ..., "why_relevant": ...}, ...]}
```

The coordinator receives those picks and writes the bid from them.